"Scaling AI Agent Development at Netflix" is an on-demand webinar that Anthropic describes as a technical session going "beyond theory". By Anthropic's account, it shows three kinds of material from Netflix: real implementations, architectural decisions and demonstrated productivity improvements. The model that Anthropic names as powering this work is Claude Sonnet 4.5, which also appears in the webinar's subtitle, "Production Insights with Claude Sonnet 4.5".